`OfContainers` is the variant of the `Container` union that loads Agent Skills in the Anthropic Go SDK. It points to an `anthropic.ContainerParams`, whose `Skills` field holds a `[]anthropic.SkillParams`, one entry per skill. The field is non-beta and is set on `anthropic.MessageNewParams`. The request must also include a code execution tool.

```go
skills := []anthropic.SkillParams{
    {Type: anthropic.SkillParamsTypeAnthropic, SkillID: "pptx", Version: anthropic.String("latest")},
}

// inside anthropic.MessageNewParams
Container: anthropic.MessageCreateParamsContainerUnion{
    OfContainers: &anthropic.ContainerParams{Skills: skills},
},
```